A community choir's rehearsal-planning app shows directors a banner: "Your workspace will be deleted at 14:30." The developer took that time from the Claude API response, and directors now rush to finish for no reason.

The app uses programmatic tool calling, in which `claude-opus-5-6` writes code that calls the attendance tool from a code execution container (tool version `code_execution_20260120` or later). Responses describe that container with an `id` and a timestamp:

```json
"container": {"id": "container_xyz789", "expires_at": "2026-01-20T14:30:00Z"}
```

The `id` is the value to send back for reuse. The `expires_at` value is a shorter rolling time, and it doesn't report the real limit, which is 30 days after the container was created. After about 5 idle minutes the container is checkpointed, and its ID restores it within that window. An accurate banner counts 30 days from the request that created the container.